A marketing agency runs a writing agent on the Claude API. Its system prompt has swollen with a style guide for press releases, another for product pages and a third for newsletters. Someone asking for a newsletter still sends all three guides to Claude.

Skills are designed for task-specific instructions that Claude should load only when they are relevant. Each skill is a folder containing a `SKILL.md` file. By default only the skill's description sits in context, and Claude reads the full file when the task calls for it.

The agency can move each guide into its own folder, with the complete instructions in that folder's `SKILL.md` and a description saying what kind of writing it covers. On a newsletter request, Claude sees all three descriptions and reads the newsletter file in full, while the other two guides stay unread.